# Comparing the two ways to migrate Claude Desktop to Claude Enterprise

An administrator migrating Claude Desktop from a cloud provider picks one option: move everyone, or let each user switch at sign-in. The options differ mainly in what happens to the keys that connect Claude to the provider, such as keys beginning with `inference` or `bootstrap`.

| | Move everyone | Let users switch |
|---|---|---|
| Cloud provider keys | Remove | Keep |
| `deploymentOrganizationUuid` | Remove | Keep |
| `disableDeploymentModeChooser` | Remove | Not set in the policy, the profile, or by the bootstrap server |
| `deploymentMode` | Remove | Unset or `any` |

Moving everyone has one extra chore when settings come from a bootstrap server: any key worth keeping must be copied into the policy or profile itself.

Switching has its own conditions. The retained keys must sit in the same `HKEY_LOCAL_MACHINE` policy or configuration profile as `importThirdPartyHistoryIntoOrgUUID`, the key holding the organization ID, because on Windows Claude reads one policy location. The welcome screen then offers **Or sign in with Claude.ai**. Cloud provider settings still govern a user while they work with the provider, and the two modes use some of the same folders on the computer.

Both options share three rules. `requireCoworkFullVmSandbox` comes out unless the organization needs tasks to run only in the VM sandbox. The `allowedWorkspaceFolders` folder list gets checked before it is kept or copied from a bootstrap server. Other keys stay where they are. One default to note is that Claude Enterprise has desktop extensions on unless `isDesktopExtensionEnabled` is set to `false`.